`codacy-cloud-cli`, one of the skills in the Codacy plugin for Claude Code, uses the Codacy Cloud CLI to run queries against Codacy Cloud. It can query repositories, issues, security findings, pull requests, tools, and patterns. According to the skill's own description, it should be used whenever the user mentions Codacy or asks about code quality metrics.